**Design note: why MCP extensions needed maturity stages**

SEP-3392 (created 2026-09-25) is the Model Context Protocol (MCP) proposal that introduced Experimental, Beta and Stable stages for extensions. It responded to gaps in SEP-2133, the earlier proposal that defined the extension lifecycle.

*Starting point.* SEP-2133 recognized two kinds of extension. An experimental one lived in an `experimental-ext-` repository and carried no stability promise. An official one lived in an `ext-` repository after graduating through an Extensions Track SEP. There was no concept of maturity.

*Problem one: official status said nothing about stability.* That single SEP was the only gate. Once past it, maintainers could change the extension at any time without Core Maintainer review, and an implementer could not tell a settled extension from one still being reworked. Repositories used their own undefined words: `ext-auth` had `specification/stable/` and `specification/draft/`, `ext-tasks` labelled its schema snapshots "Stable" and "Development", and `ext-skills` published `specification/stable/`.

*Problem two: no defined change points.* SEP-2133 let changes land whenever maintainers chose, and it required a new identifier for every breaking change. Implementers needed predictable moments at which behavior might shift. The protocol already offered one, since every MCP request declares a protocol revision, and SEP-2663 already defined extension behavior per revision. SEP-3392 therefore allowed a Stable extension to change only with a new core protocol revision.

*Prior discussion.* SEP-2596 had raised "feature maturity tiers" without resolving the matter, pointing to the alpha/beta/GA model in Kubernetes. SEP-3392 settled that question as far as extensions are concerned.